`POST /v1/organizations/users/{user_id}/sign_out` is the beta Admin API request that signs a Claude Enterprise member out of Claude on every browser and device. It ends sessions, but it deletes nothing that is already stored on a device. Computers that are linked to Cowork are also left alone and stay linked after the request completes.